**Troubleshooting questions for contributors to anthropics/financial-services**

The answers below come from the CLAUDE.md of the GitHub repository anthropics/financial-services.

*Why does a `.ps1` script look fine on macOS and fail on Windows?*
The likely cause is a non-ASCII character in a file with no byte order mark (BOM). Windows PowerShell 5.1, which CLAUDE.md describes as still the default shell on managed Windows, reads such a file in the machine's ANSI code page instead of UTF-8. A curly quote or an em dash becomes garbled text, known as mojibake, that can include a literal `"`. That character ends a string, and the entire script fails to parse.

*How is that avoided?*
Contributors keep `.ps1` files pure ASCII and write `--` in place of an em dash. Because the fault is invisible on macOS and fatal on Windows, `check.py` gates it.

*Why does `check.py` fail after a skill edit?*
One of its tests compares each `agent-plugins/<slug>/skills/` copy with the original in `vertical-plugins/` and fails on drift. The prescribed order is to edit in `vertical-plugins/` and then run:

```
python3 scripts/sync-agent-skills.py
```

*Can the pre-commit version bump be skipped?*
The repository's `pre-commit` hook keeps a plugin's `version` one patch ahead of `main`, and `git commit --no-verify` bypasses it for a single commit. The `version-bump` GitHub Action still enforces that rule on pull requests as a backstop.

*Where is the bump implemented?*
The logic is in `scripts/version_bump.py`.